**Key validated fine. What's the last step, how do I confirm it worked, and can I detach later?**

The last step is a workspace update. On Claude Platform, this Python SDK call to the Admin API attaches a customer-managed encryption key (CMEK) external key to a workspace:

```python
client = anthropic.Anthropic()

workspace = client.organization.workspaces.update(
    "<workspace-id>", external_key_id="ekey_<id>"
)

print(f"external_key_id: {workspace.external_key_id}")
```

The workspace ID begins with `wrkspc_`, and `ekey_<id>` is the external key ID. To confirm, look at `external_key_id` in the response, which shows the ID of the attached key.

You can't reverse it later, because attaching a key can't be undone. Protect the key from deletion too: if it is deleted, Anthropic can't recover the data it protects.